# How to Build with Claude, According to the Kepler Team

Kepler builds Kepler Finance, a research platform for financial analysts that pairs Claude with deterministic infrastructure. In Anthropic's April 30, 2026 article about the company, the Kepler team offered four named best practices. They are set out here as steps.

**1. Give Claude the right job.** Sort the work in the system by type. Send retrieval to a query engine and computation to a formula engine. Ask Claude to interpret, decompose or reason.

**2. Match models to stages.** Use Claude Opus for complex reasoning and Claude Sonnet for constrained, high-throughput tasks. The team's view is that running everything on one model "leaves either quality or cost on the table." Kepler's own multi-stage pipeline, as described in April 2026, used Opus 4.7 and Sonnet 4.6 in these roles.

**3. Invest in evaluation before prompts.** Build automated pipelines that check Claude's output against known-correct answers at every stage. Run two kinds of test: each stage independently, and the full pipeline end-to-end. The team explains the priority this way: "In finance, a silent regression is how you lose a client permanently."

**4. Build for provenance from day one.** Provenance is the traceable link between a result and the document it came from. The Kepler team reasons that professionals are trained to verify everything, so provenance has to shape the entire system and cannot be added at the end.